Where visual context matters to a multi-modal interaction, a Model Context Protocol (MCP) server can place a picture in a message of its prompt template. Two requirements carry MUST strength in the 2026-07-28 specification: the picture's data is encoded in base64, and a valid MIME type such as `image/png` comes with it.

```json
{"type": "image", "data": "base64-encoded-image-data", "mimeType": "image/png"}
```

The content type with this shape is image content, selected by setting `type` to `image`.